**`permission_policy` on a custom tool (Managed Agents on Amazon Bedrock)**

`permission_policy` sets how the server decides each call to a custom tool, meaning a tool that the API client runs rather than the agent, in the Claude Managed Agents beta on Amazon Bedrock. Three policies exist:

- `always_allow` allows the call.
- `always_ask` asks for a `user.tool_confirmation` first.
- `auto` judges each call and can allow it, ask, or refuse it.